Reviewing logs and error messages, looking at recent deploys, config changes, and dependencies, and narrowing the search to a particular component, service, or code path all serve one purpose: locating where a bug lives. The `/debug` skill in the Engineering plugin, from Anthropic's knowledge-work-plugins GitHub repository, groups these three activities as Step 2 of its four steps and calls that step Isolate.